The mailbox vacation response setting in Zoom Mail has two endpoints in the granular OAuth scopes reference of the Zoom plugin, which is part of Anthropic's knowledge-work-plugins repository. Get mailbox vacation response setting is mapped to `email:read:setting_vacation`, and Update mailbox vacation response setting is mapped to `email:update:setting_vacation`. Both scopes are also listed with an `:admin` suffix, as `email:read:setting_vacation:admin` and `email:update:setting_vacation:admin`.